**Worked example: a checkout change with Claude and the Growthbook plugin**

This walkthrough arranges the four sample requests from the Claude marketplace listing for the Growthbook plugin into one session. The plugin is an MCP server that connects AI assistants to GrowthBook, a platform for feature flags and experiments.

**Step 1: review earlier work.** The developer begins with this request to Claude:

```
Summarize my last 20 experiments
```

**Step 2: add a flag with a default value.**

```
Create a feature flag called `new-checkout` that defaults to `false`
```

Among the server's tools, `create_feature_flag` is the one named for this job. Five more tools concern feature flags: `get_feature_flags`, `list_feature_keys`, `get_stale_feature_flags`, `create_force_rule` and `generate_flag_types`.

**Step 3: define an A/B test.** This test compares two colors for the checkout button, one as the control and one as the variation:

```
Create an A/B test comparing two checkout button colors - control with `#007bff` and variation with `#28a745`
```

**Step 4: consult the documentation.**

```
Search the GrowthBook docs for how to set up a fact metric
```

The server's tool for searching GrowthBook's documentation is `search_growthbook_docs`.

Beyond these four requests, the server also provides three tools for defaults. They are `get_defaults`, `set_user_defaults` and `clear_user_defaults`.